`updated_at.gte` is the only `updated_at` filter on `GET /v1/compliance/apps/sessions/local`, the Claude Compliance API endpoint that lists local sessions. It returns sessions whose last inference call is at or after the given RFC 3339 time, with a UTC offset required. It combines with the `created_at` filters and leaves ordering and pagination unchanged. The filter suits polling for sessions active since a previous pass, because a session that becomes active later can only enter the result, never leave it.

```bash
curl "https://api.anthropic.com/v1/compliance/apps/sessions/local?updated_at.gte=2026-07-09T15:47:33Z" \
    -H 'anthropic-version: 2026-10-21' \
    -H "Authorization: Bearer $ANTHROPIC_COMPLIANCE_API_KEY"
```